The everyday-life connectors for Claude, which let Claude access an outside app on a user's behalf, became available on April 23, 2026. Anthropic listed them as AllTrails, Audible, Booking.com, Instacart, Intuit Credit Karma, Intuit TurboTax, Resy, Spotify, StubHub, Taskrabbit, Thumbtack, Tripadvisor, Uber, Uber Eats and Viator. The company said at the time that more connectors were on the way.